The client terminal in a database restore of self-hosted Claude Managed Agents is a second terminal, pointed at your server, in which you correct the restored records. On Kubernetes, it depends on a port forward that stays running in the first terminal, where `$server` is the name of the server's Deployment:

```bash
kubectl -n cma-server port-forward --address 127.0.0.1 svc/$server 8400:8400
```

On Docker Compose, one rule governs the client terminal: never run `docker compose` in it. Doing so would pass your client's variables to the server.